A technology reporter has heard that a chipmaker and an AI lab recently worked together on keeping AI agents under control, and she needs the basic facts for a short news item.

On September 28, 2026, NVIDIA announced the Open Agent Safety Platform, an open software platform and reference system design for strengthening AI security. In a post published the same day, "Giving companies more control over their AI agents, with NVIDIA," Anthropic said it had collaborated with NVIDIA to bring additional layers of security and control to the agent stack.

Her item can name the two pieces that the post discusses. Claude Managed Agents is Anthropic's suite of APIs for building and deploying agents, and NVIDIA OpenShell is open source software designed to control what an agent can execute and reach while it works.